**Decision Guide: When Does the Broken Link Checker Plugin Fit?**

Broken Link Checker, a plugin in the Claude marketplace, includes a component called broken-link-checker. That component is meant to be used before a check begins. The questions below help match a situation to the plugin.

**What kind of fault is suspected?** The broken-link-checker component names four targets: broken links, dead links, 404 errors and missing images. A concern about any of these falls within its stated purpose.

**What prompted the check?** The component's description offers example occasions. Two of them follow a change: a move or a relaunch. Two others follow a report: a visitor mentioned dead links, or a search tool did. These occasions are given as examples, so they are not presented as the only times to use it.

**How much needs checking?** Both scopes are covered. The plugin can look for broken links and missing images across an entire website or on a single page.

**What result is wanted?** The plugin delivers a short list of repairs. According to its marketplace listing, Claude sorts the dead links into groups by their cause and explains, link by link, the location, the problem and the action to take.